**The same file appears twice in an instruction log**

Viktor tracks which guidance files Claude Code loads during long refactoring sessions. His `InstructionsLoaded` hook, which runs whenever a `CLAUDE.md` or `.claude/rules/*.md` file enters context, recorded the project's `CLAUDE.md` at the beginning and again hours later. He suspected a bug in his script.

The hook's JSON input includes `load_reason`, which states why the file was loaded. It takes one of five values:

* `"session_start"`
* `"nested_traversal"`
* `"path_glob_match"`
* `"include"`
* `"compact"`

Once Viktor logged this field, the second entry showed `"compact"`. That value fires when instruction files are re-loaded after a compaction event, so the repeat was legitimate. The hook's matcher runs against the same field, which means he can list only the reasons he wants and leave `"compact"` out.